Five small scripts at a ski resort each hard-code their own address for managing the logins Claude uses on lift-pass and lodging systems. A new hire wants one shared HTTP helper and asks what is common to every call.

Two things are shared across the credential endpoints of the Claude Tag API, a beta for Claude Enterprise organizations only. The first is the start of the URL, which names the Bundle that holds the credentials:

```
https://api.anthropic.com/v1/organizations/claude_tag/bundles/{bundle_id}
```

The helper fills in `{bundle_id}` and appends a path such as `/credentials` or `/credentials/{credential_id}`. The second is what travels with the request: an Enterprise Admin API key and the Claude Tag API headers. The API's beta header value is `experimental-claude-tag-2026-10-21`. A helper that takes a Bundle ID, a method and a path can therefore serve all five scripts.